A real design philosophy, meaning the aesthetic movement Claude writes before making a poster or artwork, should run to 4-6 substantial paragraphs, so the sample philosophies shown to Claude are only condensed versions. Five samples are given: "Geometric Silence", "Organic Systems", "Analog Meditation", "Chromatic Language" and "Concrete Poetry". They appear, along with the note on length, in canvas-design, a skill in Anthropic's anthropics/skills GitHub repository.